**Q: I'm building an internal admin tool and was told "just get an admin key." How do I work out which credential that means?**

Look at where your organization is managed.

If it's the Claude Console (`platform.claude.com`), you have two options: a Console Admin API key or a token with the `org:admin` scope. Either one reaches the whole organization.

If it's Claude Enterprise (`claude.ai`), use an Enterprise Admin API key. That key reaches only what its scopes allow, so its access isn't automatically organization-wide.

There's one exception to both routes. On Claude Models on Google Cloud (Anthropic managed) or Claude Platform on AWS, you use that platform's credentials and no Admin API key.